The Zoom Web SDK can be loaded in a native WebView as an alternative when the native Zoom SDK is too large for an app. The Zoom plugin's SDK Size Optimization guide shows a WebView pointed at a hosted meeting page on each platform. This has no native SDK size impact, but it reduces access to native features and requires WebView setup and web hosting.

```swift
// iOS
let webView = WKWebView(frame: view.bounds)
webView.load(URLRequest(url: URL(string: "https://your-app.com/zoom-meeting")!))
```

```kotlin
// Android
webView.loadUrl("https://your-app.com/zoom-meeting")
```